Why might a request in a Claude batch job miss the cache even though its prefix matches the other requests? The reason lies in how the work is scheduled: asynchronous batch requests have no fixed sequence, and several can be handled at once. For that reason, Anthropic offers cache hits for these requests on a best-effort basis rather than as a guarantee. The combination is still supported, and a developer can use prompt caching (reusing a cached prompt prefix) with the Message Batches API as long as this limit is understood.